The operations panel of a ferry company has a button that sends the season's route notices to Claude for rewriting in the background. A dispatcher pressed it with last year's timetable loaded, and the developer now wants a second button labeled "Stop".

Claude's Message Batches API, which runs Messages API requests asynchronously, allows a submitted batch to be cancelled. The TypeScript SDK method is `client.messages.batches.cancel`, and it takes the `id` that was returned when the batch was created:

```typescript
const cancelled = await client.messages.batches.cancel(messageBatch.id);
console.log(`Status: ${cancelled.processing_status}`); // "canceling"
```

The batch object that comes back has a `processing_status` of `"canceling"`, spelled with one "l", so any comparison in the panel's code must use that exact string. The panel can show that status to the dispatcher. When the batch's results are read, a result type of `"canceled"` marks a request that was canceled.